**The `match` attribute of an Anthropic federation rule**

`match` holds the conditions that a verified JWT (JSON Web Token) must satisfy for an Anthropic federation rule to apply. It has four fields: `audience`, `claims`, `condition` and `subject_prefix`. All populated matcher fields must pass. On the `anthropic_federation_rule` data source in the Anthropic Terraform provider, `match` and its nested fields are read-only.

```hcl
data.anthropic_federation_rule.example.match.subject_prefix
```